On a federal application, the certification page declares the submission true and complete, and a false statement brings consequences under the False Claims Act. That is the reason Anthropic's small-business plugin gives, in the gotchas file of its grant-rfp-writer skill, for treating made-up past performance or outcomes as a legal risk rather than a matter of style. Its fictional bad example claims "over 500 students annually" when the real figure is 380, and cites "strong outcomes" with nothing behind the phrase.